**Can I stop Claude Code from checking whether my servers speak the newer MCP protocol revision?**

Set `MCP_PROTOCOL_NEGOTIATION` to `legacy`. This environment variable decides whether Claude Code probes MCP servers for protocol revision 2026-07-28, and it behaves in three ways:

- `legacy` turns the probe off.
- `auto` probes the kinds of server that support it.
- Left unset, Claude Code probes those servers too, but it can skip some of them.

The variable applies on the v2 MCP client runtime and only outside compatibility mode, the mode that `MCP_SDK_GENERATION=v1` selects to keep servers on the earlier handshake.

```bash
export MCP_PROTOCOL_NEGOTIATION="legacy"
claude
```